# Sorting sessions before you upgrade away from 0.16.x on Docker Compose

Use this triage when self-hosted Claude Managed Agents has been rolled back to 0.16.x or earlier on Docker Compose and the next upgrade is coming. A session volume is the storage on disk that holds a session's `/workspace` files. These old releases don't mount the volumes, so earlier files look missing even though they remain on disk and can be copied.

| What you have | What happens to it | What to do |
| --- | --- | --- |
| Volume of an archived session | The upgrade deletes it. | Copy it before upgrading. |
| Volume of a deleted session | The upgrade deletes it. | Copy it before upgrading. |
| Volume of a session lost in a database restore | The upgrade deletes it. | Copy it before upgrading. |
| Volume of any other session | The upgrade returns its files to `/workspace` as they were before the rollback. | Copy earlier only if someone needs the files sooner. |
| A file created while on the old release | It lasts only until the sandbox stops. | Don't count on the upgrade to bring it back. |

The first three rows hold even with idle cleanup off. Idle cleanup deletes the `/workspace` files of sessions that have been idle for a set time, and `CMA_SANDBOX_WORKSPACE_KEEP=0` disables it, but that setting doesn't stop the upgrade from removing those volumes.

Cleanup should still remain off throughout this period. A deployment on 0.17.x or earlier, which includes 0.16.x, leaves it disabled until it has been upgraded again. When you do put the limit back, copy wanted files first, since sessions past the limit can lose them within minutes.